The `activity_types%5B%5D` query parameter narrows the Compliance API Activity Feed on Claude Platform on AWS. Setting it to `anthropic_access` returns only Access Transparency events, which record views of your data by someone at Anthropic. The filter is optional and goes in the query string:

```http
GET /v1/compliance/activities?activity_types%5B%5D=anthropic_access
```

Keep the brackets encoded as `%5B%5D`. The request is signed with your AWS credentials, and the signature won't match if the brackets are unencoded.